A research preview tunnel in an organization without access to MCP tunnels is one possible starting point for migration in Claude Enterprise. Its page in claude.ai, under **Organization settings > Tunnels**, has no **Connect tokens** section and displays no banner. The first action is to ask the organization's Anthropic account team for access to MCP tunnels. After that, the administrator checks the tunnel's page again to see which migration path it shows.